On the Claude API, a task budget is a token figure that a developer gives the model for one complete agentic loop, meaning everything Claude does between a user's request and its final answer. Thinking, tool calls, tool results and output all draw from the same figure. The budget is advisory. A supported model such as claude-sonnet-5-6 is shown a running countdown, decides which work matters most given what is left, and brings the task to an orderly close as the tokens are consumed. The feature is in beta and needs the header `task-budgets-2026-03-13`.